**Q: The Claude Console handed me a CloudFormation file for our S3 bucket. Where can I see exactly what access Anthropic gets before I deploy it?**

Open the file itself. When you set up customer-owned storage on Amazon S3 for Enterprise Frontier Safeguards (EFS, in beta), the **Create in AWS** step in the Claude Console gives you a CloudFormation template or a Terraform file. That file holds the full policy of each role, including every action and every condition. Review it before you run it. Customer-owned storage keeps a workspace's Sealed Safety Data in a bucket in your own cloud account, and these roles are what give Anthropic access to that bucket.